A photo studio's TypeScript agent on Claude Opus 5.6 sorts shoots into client folders. To log each step, the developer takes over part of the loop and adds Claude's turn by hand. One day a move runs with its destination missing.

Several paths in the Claude SDKs can execute a `tool_use` block whose input is incomplete, which is how a stream helper's final message can end. Older versions of the tool runner, the beta helper that runs tools automatically, can run that call, so updating the SDK is the first step.

Updating does not close every path. In current releases, `generateToolResponse()` (`generate_tool_call_response()` in Python) runs the call too, as does adding the turn with `pushMessages()` or `setMessagesParams()`. The studio's code now uses these only once `stop_reason` is `tool_use` and, on a stream, after `message_stop` has arrived.